During a code review, Samuel sees that a teammate's Windows video bot joins a session and then just waits. The teammate asks whether the extra boilerplate for handling window messages is really needed in a program this small. The Zoom plugin for Claude answers this in its Windows Video SDK troubleshooting guide: add a `PeekMessage`/`TranslateMessage`/`DispatchMessage` loop on the same thread that calls `joinSession()`. The guide's words are "This is NOT optional." The Zoom Video SDK posts each event to the thread's message queue, and callbacks fire only when those messages are processed. Samuel suggests the loop from the guide's minimal example, where `g_joined` is a flag that `onSessionJoin()` sets to true:

```cpp
sdk->joinSession(ctx);

while (!g_joined) {
    MSG msg;
    while (PeekMessage(&msg, NULL, 0, 0, PM_REMOVE)) {
        TranslateMessage(&msg);
        DispatchMessage(&msg);
    }
    Sleep(10);
}
```